Screenshots of long Cowork conversations are how a wind-farm operator's staff currently hand work to the next shift, and a developer would rather fetch the conversation as data. In a Claude Enterprise organization, the Compliance API can return it. Cowork running in Claude Desktop on a user's machine produces a local session, and its transcript lives at the session's path with `/messages` added. Authenticate with a Compliance Access Key that has the `read:compliance_user_data` scope; an Admin API key (`sk-ant-admin01-...`) gets 403 Forbidden.

```bash
curl --fail-with-body -sS \
  "https://api.anthropic.com/v1/compliance/apps/sessions/local/clls_01HxKpLmNoPqRsTuVwXyZaBc/messages" \
  -H "x-api-key: $ANTHROPIC_COMPLIANCE_ACCESS_KEY" \
  -H "anthropic-version: 2026-10-21"
```

The response holds a `session` envelope with the session's metadata, a paginated `data` array of messages, and `next_page` for the rest. Nothing in the messages is masked, so URLs, credentials, and personal data arrive as typed, and the output should be treated as sensitive.